**One of our admins changed some settings yesterday, and I filtered the Activity Feed on `anthropic_access` to find it. Zero results. Bug?**

That's expected. The `anthropic_access` type belongs to Access Transparency, which records Anthropic employees viewing your covered content. It doesn't record what your own organization does. Your admin's changes, your API calls and your reads of the Compliance API are handled by the standard event types of the Compliance API Activity Feed. Both kinds of activity live in the same feed, so remove the `anthropic_access` filter and look among the standard Activity Feed event types for the admin action.